**Q: Zoom sent my endpoint an `endpoint.url_validation` event. In the Zoom plugin's handler, I figure that goes through the signature check and gets a plain 200 like everything else?**

It is handled differently. In `handleWebhook` from the Zoom plugin's "Meeting + Webhooks + OAuth Refresh Orchestration" guide, the URL validation branch comes first and returns before any signature verification runs:

```ts
if (req.body?.event === 'endpoint.url_validation') {
  const plainToken = req.body.payload?.plainToken;
  const encryptedToken = crypto.createHmac('sha256', secret).update(plainToken).digest('hex');
  return res.json({ plainToken, encryptedToken });
}
```

The handler reads `plainToken` from the event's payload and computes `encryptedToken` as its HMAC-SHA256 hex digest, keyed with the webhook secret. It then replies with JSON containing both values rather than the text `ok`.